**Dynamic Client Registration is a ratified RFC. Why would MCP bother adding something else?**

Ratification did not make it easy to use. OAuth 2.0 Dynamic Client Registration (DCR, RFC 7591) lets a client register just in time by sending its metadata to an endpoint on the authorization server. SEP-991, the Model Context Protocol proposal created 2025-07-07, observed that developers were running into implementation difficulties with DCR in an open ecosystem such as MCP. Servers have to manage unbounded registration databases, deal with expiration and trust metadata that clients assert about themselves. Those difficulties motivated the adoption of OAuth Client ID Metadata Documents, in which the client ID is an HTTPS URL pointing to a JSON document, even though that specification was still a draft.